**Where do I choose the Claude model in the Claude Agent SDK?**

Chatty question from someone who just got the TypeScript Hello World demo working: I'd love to try a different Claude model on the same prompt. Is that an environment variable, or something in code?

**Answer:** You can do it in code. The `options` object passed to the Claude Agent SDK's `query()` function has a `model` field that selects the Claude model. The Hello World example lists four values for it: `"sonnet"`, `"opus"`, `"haiku"` and `"inherit"`.

```typescript
import { query } from '@anthropic-ai/claude-agent-sdk';

const q = query({
  prompt: 'Summarize this project',
  options: { model: "opus" }
});
```

To compare results, change that string, for example to `"haiku"` or `"sonnet"`, and run the script again.